**The Workbench in the Claude Console**

The Workbench is the part of the Claude Console where users can experiment with Claude. The Claude Console itself is the product in which organizations building with the Claude API create API keys, add users to their team, and set up billing. An organization reaches the Workbench through the Claude Console account that it creates for API access.